A site-reliability engineer at a streaming service wants a live dashboard of Claude Code activity. A teammate wants to reread whole sessions weeks later. They are arguing over which single pipeline to build.

Two tools overlap here and answer different needs. OpenTelemetry (OTEL) logging, offered for Cowork and through Claude Code monitoring, streams per-event telemetry to infrastructure that the company runs, as activity occurs. That suits the live dashboard. The Compliance API's session endpoints retrieve retained per-session transcripts from Anthropic after the fact, which suits the later review. They serve Claude Enterprise content and take a Compliance Access Key with `read:compliance_user_data`.

OTEL can also capture prompts and responses, so it may look sufficient for both jobs. For retrieving the content of Cowork and Claude Code sessions, however, Anthropic recommends the Compliance API.